**I've heard Claude Code only runs on Macs and Linux machines. Half of my team is on Windows laptops, so are we out of luck?**

No, Windows is covered. Anthropic's product page for Claude Code, the coding product that takes on work such as bug fixes, tests and multi-day migrations, lists it as available for three operating systems: macOS, Linux and Windows. A team with some developers on Macs, some on Linux and the rest on Windows laptops therefore falls entirely within that list, and nobody has to switch operating systems to use Claude Code.